**How would I ask the VillageSQL plugin to bring pg_trgm over from Postgres?**

With the VillageSQL Skills plugin installed from the Claude marketplace, invoke the vsql-extension-builder skill with a porting prompt. The listing uses pg_trgm, the trigram extension, as its own example:

```
/vsql-extension-builder Port the pg_trgm trigram extension from PostgreSQL to MySQL
```

A prompt like this activates the skill's PostgreSQL porting guide, a dedicated guide for moving PostgreSQL extensions to MySQL, and the skill then walks through the adaptation. The result is an extension for VillageSQL, which is MySQL with extensions.